Wen writes a Claude Code plugin for his firm's release process and has verified it against exactly one build of a helper plugin. So far he has been telling coworkers in chat not to update the helper.

An exact version constraint on the plugin dependency replaces that reminder. In his `.claude-plugin/plugin.json`:

```json
{
  "name": "deploy-kit",
  "version": "3.1.0",
  "dependencies": [
    { "name": "secrets-vault", "version": "=2.1.0" }
  ]
}
```

With `=2.1.0` and no other plugin constraining `secrets-vault`, the dependency stays at `2.1.0`. Auto-update skips newer versions for as long as `deploy-kit` is installed, and that includes `2.1.x` patches, which a range such as `~2.1.0` would allow.

Selecting a version by tag works only for git-backed dependencies. With an `npm`, `archive`, or `command` source, users can get a version outside the constraint, and the dependent plugin is then disabled at load.